`access_via` on a `claude_security_finding_updated` activity (Compliance API, `GET /v1/compliance/activities`) says how the actor was authorized to resolve or reopen a Claude Security finding. `"owner"` is the scan project's owner, `"member"` an individually added member, `"organization_share"` a project shared with the actor's organization, and `"organization_admin"` an administrator of the organization's security scanning. `"organization_capability"` is an all-projects capability such as "Manage all projects", which applies to every project in its workspace. `"unspecified"` is also possible. The field is absent when an automated process made the change or no project relationship was involved, and events recorded before its introduction omit it.